**Months ago I deleted the role that Anthropic's setup created in AWS, since verification was over. Now I'd like to refresh that linked account in the Verification Portal. Is the old verification enough?**

It isn't. A refresh of a linked AWS account needs Anthropic's verification access to be in place, so grant it again first. On AWS, that access is a role named `AnthropicVerification`, whose only permission is to read its own definition. The same rule covers a Google Cloud project, where the access is read-only access to the project's basic details and its IAM policy.

Deleting the role didn't undo the link itself. You were free to remove the access at any time, and the account stayed linked. Only the refresh has to wait until the access is back.